**Access for engineers who work through findings**

An engineer assigned to clear a backlog of reported vulnerabilities needs to see each finding, change its status, and begin fixing it. Claude Security, which watches codebases for vulnerabilities and is a beta feature of Claude Enterprise accounts, has a Project role covering exactly these tasks. A Project is the set of repositories that Claude scans together, and roles are assigned by clicking Share inside it. The role for viewing findings, updating status, and starting fixes is called Triage.